**Before sessions borrow the proxy's cloud identity**

Letting Claude Code self-hosted sessions act with the proxy's cloud identity calls for two precautions first. One is making sure the identity's secrets file entry lists no secret stores or other risky hosts. The other is switching on best-effort blocking of dangerous cloud calls, which the self-hosted Agent Proxy (public beta) controls through an environment variable named `SELF_HOSTED_AGENT_PROXY_BLOCK_DANGEROUS_CLOUD_CALLS`.